**Am I right that a Claude for Manufacturing dashboard shown in the chat shouldn't say "Updated" in its header?**

Yes, that's correct. Under the plugin's artifact style guide, the word "Updated" is printed only on a page that was published in that run. If the same page is offered in the conversation instead, its header reads "Generated [timestamp] · data as of [timestamp]". The "data as of" clock, which shows how fresh the underlying data is, appears in both versions; only the first label changes. The guide refers to `live-dashboard.md` for this rule, the file that governs how the plugin's two live dashboards, Operations and the Quality Register, are published and updated in place.